Code that creates a Claude Managed Agents (beta) session and then assumes a container is already running rests on a wrong premise. Creation alone neither begins work nor provisions the sandbox in which tools execute; the sandbox is brought up the first time the session needs it. A session is merely registered in this way when the create request leaves out `initial_events`, the field that seeds a session.